A cache probe is a small scratch script that checks whether prompt caching on the Claude API is working for a given project. It is written for that project's own stack. The probe is the method to reach for when there is no usage history to read: with no past responses to inspect, the script produces its own usage numbers by making real requests and printing what the API reports.